**Is there something to compute? Deciding how to give Claude a large artifact**

One question settles how a big table or artifact should reach Claude: does the task extract or compute something from it? If so, most of the content never has to occupy the context. The file can be mounted in a sandbox where Claude does the work, and the answer alone comes back as input. If not, the trip through the sandbox adds tokens with no benefit and should be left out. On the Claude API, the mounting-and-computing route is the Files API plus code execution.